**Our Slack workspace is already connected. Can I bring it into Terraform state with Anthropic's provider?**

Yes. The Anthropic Terraform provider's `anthropic_beta_claude_tag_slack_workspace` resource supports import through the `terraform import` command:

```shell
terraform import anthropic_beta_claude_tag_slack_workspace.example_beta_claude_tag_slack_workspace '<id>'
```

Importing first is useful because a workspace can already store settings, for example from claude.ai. The first apply clears any stored `enabled`, `instructions`, `model`, `environment_id` and `guest_policy` that the resource's `settings` leaves out, the plan does not list them, and a cleared value cannot be restored. To see what is stored, import the workspace and run a plan, then add to `settings` whatever you want to keep.